The Small Business plugin from Anthropic sets a firm scheduling rule for Claude in its chain-seams guide: "Never propose or book a time on a suggestion tool's answer alone." Claude is told to take three steps in order. It reads the actual events for the candidate day, confirms that the window is clear, and only then puts the time in front of the owner. The rule follows the guide's warning that `suggest_time` can report a day with a real conflict as available.